The export code for a Claude-powered gym workout planner writes camelCase keys and sorts every list alphabetically, as the rest of that codebase does. Now its author wants it to feed a hillclimb eval report, and needs to know which habits to drop.

A hillclimb `state.json` file is JSON with `snake_case` field names, so the keys are `perf_fields` and `metrics_md`. It declares its version in a top-level field whose value is exactly `"hillclimb/v2"`. Arrays preserve their order, which matters for `variants`, where the baseline must come first. The export should write that list in its intended order and skip the sort.

An excerpt, with the required `examples` array not shown:

```json
{
  "schema": "hillclimb/v2",
  "metrics": [{ "id": "fits_time_limit", "kind": "binary" }],
  "variants": [{ "id": "baseline" }, { "id": "v1" }]
}
```